# Handoff memo: giving a pipeline access to the Claude Admin API

To the engineer taking over the provisioning pipeline: the job authenticates through workload identity federation (WIF), in which a JWT is exchanged for an Anthropic access token. Automated workloads should not log in interactively.

**The part only a person can do.** The job relies on a federation rule with `oauth_scope: org:admin`. Its target is a service account whose `organization_role` is `admin`. This particular rule must be created by a human in the Claude Console, so plan a manual step if it ever has to be rebuilt.

**What the job sets.**

```bash
export ANTHROPIC_FEDERATION_RULE_ID=fdrl_...       # the org:admin rule
export ANTHROPIC_ORGANIZATION_ID=<org-uuid>
export ANTHROPIC_SERVICE_ACCOUNT_ID=svac_...       # optional
export ANTHROPIC_IDENTITY_TOKEN_FILE=/path/to/jwt
ant beta:organization:workspaces list
```

The service account variable names the rule's target and can be left out. `ANTHROPIC_IDENTITY_TOKEN` is the alternative to the file variable. In SDK code, build the client without arguments: the SDK, like the CLI, exchanges the token on its own and refreshes it ahead of expiry.

**The single-use trap.** By default, a JWT carrying a `jti` claim is accepted once, and GitHub Actions tokens carry one. Whatever writes `/path/to/jwt` has to put a new JWT there ahead of every new process and every refresh. If the job grows into a series of `ant` commands, move it to a federation profile, which saves the access token from one command to the next.

**Before upgrading the SDK or CLI.** Newer releases send API version `2026-10-21` by default. On that version, several Admin API and Claude Enterprise responses omit fields that used to be there, and no error reports it. Check each field the pipeline reads against its new name.